Data from children under 13 brings parental consent, notice, deletion rights and strict retention and sharing limits when the collector operates an online service directed to children or has actual knowledge, according to the use-case-triage skill in Anthropic's claude-for-legal privacy-legal plugin; the regime it names is COPPA. Education records get a separate question. Where a school, or a service provider acting for one, holds them, the skill points to consent requirements for disclosure and carve-outs for directory information, which it places under FERPA.